**Code review: a refusal check that treats Microsoft Foundry as one platform**

A pull request added a lookup of the models that have Claude's classifier refusals in the Messages API. A classifier refusal is a response with `stop_reason` equal to `refusal`, returned when a safety classifier declines a request. The Python table uses display names as the app's own labels:

```python
REFUSAL_MODELS = {
    "foundry": [
        "Claude Opus 5.5", "Claude Opus 5", "Claude Sonnet 5.6",
        "Claude Sonnet 5.5", "Claude Haiku 5.5",
    ],
}
```

**Reviewer:** These five models are correct for Microsoft Foundry (hosted on Azure), and they are the whole list there. The key is the problem, since Foundry has two hosting options with different coverage.

Microsoft Foundry (hosted on Anthropic) lists 12 models in the Messages API: Claude Fable 5.2, Claude Mythos 5.2, Claude Fable 5.1, Claude Mythos 5.1, Claude Fable 5, Claude Mythos 5, Claude Opus 5.6, Claude Opus 5.5, Claude Opus 5, Claude Sonnet 5.6, Claude Sonnet 5.5 and Claude Haiku 5.5. The Azure-hosted option omits seven of them: every Claude Fable model, every Claude Mythos model and Claude Opus 5.6. Please split the key in two.

You mentioned adding Google Cloud next. Claude Models on Google Cloud (Anthropic managed) and Claude Models on Google Cloud (Google managed) both list the same 12 models as Anthropic-hosted Foundry, so all three entries can share one list.

Separately, don't let this table gate detection. Read `stop_reason` before the content, because a refusal arrives with HTTP 200 and error handlers miss it.